The chain-seams guide in Anthropic's Small Business plugin gives Claude a check to run before passing anything across a seam, which is a join between two skills in a command. Claude should ask what the value measured and whether the skill receiving it measures the same thing. A "no" does not block the handoff. In the guide's words, "the value still crosses, but it crosses as labelled context, never as an input to arithmetic."